An application's own job states, such as "pending" or "done", can't be copied straight into a Claude Messages API tool result for an async call. The block below is rejected:

```json
{
  "type": "tool_result",
  "tool_use_id": "toolu_example",
  "status": "done",
  "content": "The report is ready."
}
```

Only `"running"`, `"completed"` or `"failed"` is valid in the `status` field of a `tool_result`, so the value has to be replaced with one of them. Otherwise the API responds with the 400 `invalid_request_error` `Input should be 'running', 'completed' or 'failed'`.